**A personal task in Slack, using your own connected tools**

Tomás, a backend engineer, wants help sorting through his own planning notes without leaving Slack. The notes sit in tools he already connected to his claude.ai account, and nobody else on the team cares about the result.

A one-to-one DM with Claude Tag, Anthropic's Claude inside Slack, is the right place. The DM runs the same engine as a channel session, but on Tomás's own claude.ai account and with his own claude.ai connectors. It reaches whatever his account is connected to, and the work is attributed to him. One-to-one DMs are best for personal tasks that use one's own data.

Pull requests are the exception to that attribution. If Tomás later asks Claude in the same DM to fix a bug and open a pull request, the Claude GitHub App is its author, just as in channels.